**Q: I turned on Mantle in Claude Code but never typed an endpoint address anywhere. Where does it get one, and can I send traffic somewhere else?**

You don't have to supply one. Claude Code builds the URL for Mantle (Amazon Bedrock's endpoint for the native Anthropic API shape) from your AWS region. It works out that region using the same order of precedence it applies to a regular Amazon Bedrock setup.

When you want a custom endpoint or a gateway instead, override the computed address with `ANTHROPIC_BEDROCK_MANTLE_BASE_URL`:

```bash
export CLAUDE_CODE_USE_MANTLE=1
export ANTHROPIC_BEDROCK_MANTLE_BASE_URL=https://your-gateway.example.com
```

If that gateway injects AWS credentials on the server side, also set `CLAUDE_CODE_SKIP_MANTLE_AUTH=1` so Claude Code stops authenticating requests itself.